A market research team has an MCP server that turns cluttered web pages into clean text, and people keep reminding Claude to use it. Jonas, their administrator, wants it used for every page.

In Claude Desktop on 3P, `replacesBuiltinTools.WebFetch` in a `managedMcpServers` entry names a tool of that server that returns a page as text. Claude's web fetch then gets every page through it, passing the URL in an argument named `url`. Unset keeps Claude Desktop's own fetch.

```json
"replacesBuiltinTools": { "WebFetch": "read_page" }
```

Jonas sets it on one server only, because otherwise web fetch turns off. Web fetch also stops for anyone given this server who has it turned off. The server decides what it reaches: `allowedEgressHosts` and the sandbox do not limit it. He also lists `WebFetch` in `disabledBuiltinTools` for older versions, for Claude Code outside the app, and for groups without the server.